# Troubleshooting Run Deployment Now (Claude API, beta)

Run Deployment Now runs a deployment on demand through `POST /v1/deployments/{deployment_id}/run`. Each entry below covers a point of confusion about its request or about the deployment run that it returns.

**The response has status 200 but includes an `error` object.**
A deployment run, typed `BetaManagedAgentsDeploymentRun`, records failed session creation as well as successful creation. Anthropic's example 200 response itself contains an `error` field:

```json
{
  "message": "message",
  "type": "environment_archived_error"
}
```

The object has two members. `type` names the error, with `"environment_archived_error"` as the example value, and `message` is the accompanying string. Inspect this field in addition to the HTTP status.

**The run record says nothing about how the session progressed.**
That is the record's defined scope. It captures the outcome of session creation and performs no session lifecycle tracking.

**One record is expected to cover several executions.**
A `BetaManagedAgentsDeploymentRun` stands for a single deployment execution. It is a persistent record, and an append-only one.

**It is unclear which header values to send.**
Compare your request with Anthropic's examples for the Claude API, Claude Platform on AWS and Google Cloud (Anthropic managed). Every one of them includes these two lines:

```bash
-H 'anthropic-version: 2026-10-21' \
-H 'anthropic-beta: managed-agents-2026-04-01' \
```

**The script tries to put the deployment ID in a JSON body.**
The identifier belongs in the URL as the `deployment_id` path parameter. The example request to `api.anthropic.com` has no body and sends `Content-Length: 0`.